**Edits in the Claude Code chat panel in VS Code feel a bit quicker lately. Is that my imagination?**

Probably not, if you are on Claude Code 2.1.309 or later. That version improved the speed of Edit and Write in the VS Code chat panel.

After each edit there is a wait for new problems to appear. That wait used to last 1 to 1.5 seconds, and 2.1.309 reduced it to 0.75 seconds in most cases. The 0.75-second figure is stated for most cases rather than all of them, and the change applies to the chat panel in VS Code.